A developer at a design studio matches Claude Tag sessions, which start in Slack, to the threads they served. He keyed his table on the thread identifier alone, and he cannot place the rows where it is empty.

In the Compliance API's `GET /v1/compliance/apps/sessions/remote` response, a session's `slack` object holds two identifiers he needs together:

```json
{
  "channel_id": "C0456EFGH",
  "thread_id": "1700000000.000100"
}
```

`channel_id` is Slack's identifier of the channel, as above, or of a direct message, such as `D0789JKLM`. `thread_id` is the `ts` of the thread's first message, the value that Slack and the Activity Feed name `thread_ts`. It is unique only within `channel_id`, so the table's key must be the pair. A null `thread_id` means that the conversation is a whole channel or direct message.